**`leadScores` and `researchResults` in Common Room's account-research skill**

`leadScores` is an Organization property used by the Common Room plugin's `account-research` skill. It returns one entry per configured score, in this shape:

```
{scoreId, score, percentile}
```

The skill tells Claude to report the raw score or the percentile and never a label. A second Organization property, `researchResults`, holds research answers from RoomieAI, one of Common Room's research sources. Each answer carries its `promptName`, and `isPrimaryPrompt` marks the one that is the primary account summary.